**Why the channel matters in crisis support: RAINN's standard**

A survivor of sexual violence may fear repercussions for asking for help. William Bondurant, CTO of RAINN (the Rape, Abuse & Incest National Network), gave this as the reason the choice of communication channel carries so much weight. In a Q&A with Anthropic, he said that every channel RAINN builds has to be anonymous, confidential and encrypted, since a person in crisis needs to trust it completely. He added that the trust must reach the platform itself and not rest only on RAINN's promise. Signal, WhatsApp and Telegram work for this purpose, he said, because no one, whether employees or bad actors, can see the messages.

That reasoning shaped RAINN's move beyond its traditional phone, online and text hotline. It added Signal and WhatsApp, where a survivor can make contact without giving any information about who they are. At the time of the interview, Bondurant described Telegram as coming soon.

The Signal integration shows how the standard is met in practice. A survivor finds RAINN on Signal the same way they would find anyone else on the app. The message arrives in the console that support specialists already use, so specialists are not logged into Signal and do not switch tools. Bondurant said the conversation is end-to-end encrypted and that RAINN's system retains no survivor PII (personally identifiable information).

RAINN built its own pipeline, with Claude Code's help, to redact personal details such as an address in real time and to keep messages from being logged or stored. According to Bondurant, that redaction runs entirely in RAINN's system, and the survivor's message is never sent to or stored by Claude.